Before a payer's newly mapped claims are handed off to the main fraud-detection skill in anthropics/healthcare, the load is checked and the results are reported. Claude executes the payer's converter, follows it with `~/.claude/data/healthcare/fraud-detection/ingest/<payer>/validate.sql`, and then reports the counts along with whatever validation failures turned up. This sequence is step 5 of the skill's LOAD-CLAIMS.md guide, titled "Load + validate".